**`create()`, then `accumulate(event)`, then `message()`: when each call happens**

`MessageAccumulator.create()` is the static factory for the Anthropic Java SDK helper that turns a Claude API stream into a `Message`, and it runs before the stream opens. During the stream, `accumulate(event)` receives every `RawMessageStreamEvent`. After the stream has finished, `message()` hands over the result. `BetaMessageAccumulator` is used in the same manner when the object being built is a `BetaMessage`. Here `client` is an `AnthropicClient` and `createParams` a `MessageCreateParams`:

```java
MessageAccumulator messageAccumulator = MessageAccumulator.create();

try (StreamResponse<RawMessageStreamEvent> streamResponse =
         client.messages().createStreaming(createParams)) {
    streamResponse.stream().forEach(event -> messageAccumulator.accumulate(event));
}

Message message = messageAccumulator.message();
```